A developer on a travel-itinerary planner saw a model's details as JSON in a terminal, then wrote Python that indexes the result with square brackets, like a dictionary. The script stops with `TypeError`.

In the Anthropic Python SDK, a model object from the Claude Models API is typed. Every field is an attribute, `capabilities` included, so bracket access raises `TypeError`. Dot access fixes it, shown here for Claude Opus 4.8 with `client` as the SDK client:

```python
m = client.models.retrieve("claude-opus-4-8")
# m["capabilities"] raises TypeError
if caps := m.capabilities:
    caps.context_management.supported
```

Empty values need attention too. The `capabilities` field itself may be `None`, which the `if` line handles. Some entries further down, such as `context_management.compact_20260112`, can also be `None`, so the planner should test such an entry before reading anything from it.